Effort caps define how far members of a Claude Enterprise organization can adjust effort. A member can change the effort level for any conversation, as long as it stays within the organization's effort cap for that model and any cap set by the member's custom role. When the default effort is higher than a cap that applies to someone, that person's conversations start at the highest level they're allowed.